# Glossary: preview terms on the Claude Managed Agents event stream

These terms apply to event deltas in Claude Managed Agents, a beta feature (header `managed-agents-2026-04-01`).

**Buffered `agent.message`.** This is the default carrier of an agent's response text on the session event stream. It is emitted only after the model request that produced it completes, so a reader waits for the whole request.

**Preview.** A preview is the same text rendered incrementally while the model is still generating. Event deltas supply it on connections that opt in.

**`event_start`.** This event announces that a previewed event is beginning, and it gives that event's type and `id`:

```json
{"type": "event_start", "event": {"type": "agent.message", "id": "sevt_01abc..."}}
```

**`event_delta`.** These events follow the start of a previewed `agent.message`, and each carries a fragment of text:

```json
{"type": "event_delta", "event_id": "sevt_01abc...", "delta": {"type": "content_delta", "index": 0, "content": {"type": "text", "text": "Here is the summary"}}}
```

**`event_id`.** This field on a delta names the event that the fragment extends.

**`delta.index`.** This field names the content block that the fragment extends within that event.

**Persisted event.** A persisted event has its own `id` and `processed_at`, and its type follows the `{domain}.{action}` pattern, as `agent.message` does. The two preview events differ on both counts. Neither `event_start` nor `event_delta` has an `id` or `processed_at` of its own, and the only identifier either one holds is the `id` of the event being previewed. Their type strings are the exception to the naming convention, so code that splits every type on a dot needs a separate path for them.